Unresolved imports greet the developer of a beekeeping-log app as soon as he pastes in the code that starts a capped agent run. He put all five type names into one `use` line.

The Claude Managed Agents types in the Anthropic Rust SDK that he needs come from two modules. The three session types, `SessionCreateParams`, `BetaManagedAgentsBudget` and `BetaManagedAgentsSessionAsyncToolsParams`, are in `anthropic::types::beta::sessions`. The two money types, `BetaCurrency` and `BetaMonetaryAmount`, are one level up, in `anthropic::types::beta`.

```rust
use anthropic::types::beta::sessions::{
    BetaManagedAgentsBudget, BetaManagedAgentsSessionAsyncToolsParams, SessionCreateParams,
};
use anthropic::types::beta::{BetaCurrency, BetaMonetaryAmount};
```

With both lines in place he can build a cap, whose amount is a string in cents (`"500"` is $5), wrap it in `BetaManagedAgentsBudget::limit(...)`, and pass the parameters to the beta method `client.beta().sessions().create(params)`. For other types, the general pattern is that they live in the module of their resource, such as `anthropic::types::beta::vaults` for `client.beta().vaults()`.